**Lattice and virtual multiplex immunofluorescence**

Strand AI is a company that builds AI models to predict missing biological readouts from data that researchers already have. It offers a connector for Claude, listed in the Claude marketplace under the description "Predict spatial proteomics from H&E histology slides".

The first capability that the connector makes available is Lattice. Its input is a routine H&E histology slide, meaning tissue stained with hematoxylin and eosin. Its output is a set of spatially resolved protein-marker channels, each of which predicts where a marker appears across the slide. Strand AI calls this output virtual multiplex immunofluorescence. The word "virtual" reflects that the channels are predicted by a model from the H&E image, with no further stain applied to the tissue.

Lattice is a direct case of the company's general aim. The data already in hand is the H&E slide, and the missing readout is the spatial protein information. Strand AI's listing says that this lets teams recover spatial proteomics from archival tissue without extra staining or sample consumption.

Two conditions limit how the connector may be used. Every slide must be de-identified. The connector is also for research use only, and it is not for clinical or diagnostic procedures. Predicted marker channels from Lattice therefore belong in research work, and that restriction applies whether the slide is new or comes from an archive.